A startup founder is torn between shipping an AI agent to customers now and proving it on her own staff first. Block chose a sequence she can study. Anthropic's case study says Block was focused on internal productivity while developing customer-facing AI products. Some agentic products already existed in its ecosystem, but Block prioritized quality before wider deployment. Its internal use of codename goose, the AI agent running on Claude in Databricks, served as a testing ground for the infrastructure and design principles of its next customer offerings. Bradley Axen, Block's Principal Data and Machine Learning Engineer, said, "We're learning what works and how to make it easier for people to pick it up." He described the target too: "The big opportunity is having an LLM translate someone's intent into actions on our systems."